**Do I have to unlink and relink from scratch? I refreshed our linked AWS account in Anthropic's Verification Portal and got "Couldn't verify access".**

No. The account stays linked while you fix this, so the job is to grant the access again. The steps are the same for an AWS account, a Google Cloud project or an Azure subscription:

1. Open the **Linked accounts** page, click **Link account**, and enter the same account. A Google Cloud project is entered by its project ID, not by the number that the page lists.
2. Run the setup that the portal displays.
3. Click **I've granted access**, and then click **Verify**.

Should "Account limit reached" appear when you click **Next**, contact Anthropic support and say that the account is already linked.